Searching for the CRM, portfolio system or custodian does not cover alternative-investments platforms, so the `/pre-meeting` skill in Anthropic's Claude for Financial Advisors plugin has Claude look up CAIS, iCapital, Addepar and similar platforms by their own names. Each connected one gets a single added `source-extract` read, unless the prep doc reads its holdings already, in which case lookthrough reports its alts. If the advisor's book-of-record choice decides the matter, the read is held until they answer and is sent only when that choice leaves the holdings unread. This is the held-away alts check.